**Which account can run a full auto-connect test**

An Owner or Primary Owner of a Claude organization on the Team or Enterprise plan is the person who can test a connector's auto-connect from start to finish. A connector builder whose company already has such an organization can work there, and one without it can set up a new Team organization for the purpose. These are the requirements for testing Enterprise Managed Auth (EMA) end to end.